Whether a fallback model served a Claude beta Messages API response is signalled by one entry in `usage.iterations`. In a server-side fallback request, a hop that was declined shows up as ordinary `message` entries, and so do the earlier tool-loop iterations of the hop that served the turn. Only the terminal entry differs: if the returned message is a fallback hop's output, the iteration that completed it gets a special type instead of `message`. That type, holding the fallback-model attempt's token usage, is `BetaFallbackMessageIterationUsage`.